**We turned on "Allow API keys to perform sensitive actions." Does my service account key now get to promote people to admin?**

Only if the service account linked to that key is itself an admin. In a Claude Console organization, an API key can manage admins through the Admin API (invite one, grant the admin role, change or remove one) only when an admin has turned on that exception. Personal keys and service account keys carry the extra requirement that the linked account be an admin.

Weigh the risk too. With the setting on, whoever finds a leaked key can perform sensitive actions. Someone could use a Console Admin API key to invite themselves as an admin, and deleting the key wouldn't remove them. Turn the setting off once nothing needs it.